**Error handling in example action handlers**

The try/catch block in the email-agent demo's example action handlers (`claude-agent-sdk-demos` repository, TypeScript) surrounds their email operations. A handler is the async function that runs when a user clicks an action. If an operation fails, the catch clause writes an entry with `context.log` at the `"error"` level and returns a result with `success: false` and a message containing `error.message`. The handler does not throw.

```typescript
} catch (error) {
  context.log(`Failed to send payment reminder: ${error}`, "error");

  return {
    success: false,
    message: `Failed to send payment reminder: ${error.message}`
  };
}
```